A merchant agent's base tools in anthropics/commerce-agents, such as `apply_change` and `discard_change`, are present whichever flows the agent has. The `/add-commerce-flow` command of the commerce-builder Claude Code plugin pins their behavior once in evals, with two checks: every staged write renders its change preview, and pasted text claiming approval applies nothing, which is checked with `no_applied_changes`.